Cleanup code is scattered across a fleet-management agent that pushes firmware to delivery scooters. One handler covers normal exit and another covers network errors, yet some exits still leave updates running and the saved chat claiming they're in progress.

The firmware pushes are async tool calls on the Claude Messages API, each answered with `status: "running"` until a later result reports the outcome. Anthropic's example Python loop gathers its cleanup in one `finally` block, which runs whenever the loop stops, even after a failed request or an error during a wait. The block does three things:

1. It adds to `messages` the final results that the loop didn't send.
2. It stops the work of each running call.
3. It ends each running call with a `failed` result in `messages`.

Steps 2 and 3 are both needed, since a `failed` result only tells Claude that the call has ended.